When Claude turns policy prose into JSON rules, a rule can come out with a field that doesn't exist, a category that isn't allowed, or a placement key in the wrong clause. The Python content moderation pipeline from the Claude Cookbook guide "Content policy enforcement with Claude", published August 13, 2026, finds all three statically. The rule below uses `"liquor"`, which is missing from the `ad_category` enum, so a problem is reported under its id, `bad2`. The function doing this is `validate_document`.

```python
broken = {
    "derived_fields": {},
    "rules": [
        {
            "id": "bad2",
            "action": "block",
            "when": {"field": "ad_category", "op": "eq", "value": "liquor"},
        },
    ],
}
validate_document(broken, schema, context_schema)
```